Threshold compaction, the Claude Platform beta feature that summarizes older context at a token threshold, supports these models:

- Fable: `claude-fable-5-2`, `claude-fable-5-1`, `claude-fable-5`
- Mythos: `claude-mythos-5-2`, `claude-mythos-5-1`, `claude-mythos-5`, `claude-mythos-preview`
- Opus: `claude-opus-5-6`, `claude-opus-5-5`, `claude-opus-5`, `claude-opus-4-8`, `claude-opus-4-7`, `claude-opus-4-6`
- Sonnet: `claude-sonnet-5-6`, `claude-sonnet-5-5`, `claude-sonnet-5`, `claude-sonnet-4-6`
- Haiku: `claude-haiku-5-5`, `claude-haiku-4-5-20251001`

The feature uses the beta header `compact-2026-01-12`.